**Why won't `Anthropic::AWSClient` accept my middleware in Ruby?**

*After upgrading the Ruby SDK for Claude API version `2026-10-21`, our gateway stopped seeing `x-api-key`. A middleware fixed it on `Anthropic::Client`. How do I attach it to the AWS client?*

`Anthropic::AWSClient` has no `middleware:` argument, so the middleware goes with every request. The upgraded SDK sends the key as `Authorization: Bearer <key>`, and this lambda moves it back to the header your gateway reads:

```ruby
send_x_api_key = lambda do |req, nxt|
  next nxt.call(req) unless req.headers["authorization"] == "Bearer #{api_key}"
  nxt.call(req.with(headers: {**req.headers.except("authorization"), "x-api-key" => api_key}))
end
```

On each call made through the AWS client, add this option:

```ruby
request_options: {middleware: send_x_api_key}
```

The lambda's first line passes through any request that doesn't carry the key, such as one redirected to another origin.